**Our config loader supplies values at runtime, so environment variables are awkward. Can region and key go straight into the Claude Platform on AWS client, whatever the SDK language?**

Yes. Pass `aws_region` and `api_key` when creating the client, in place of setting `AWS_REGION` and `ANTHROPIC_AWS_API_KEY`. In Python, where `key` is the value from your loader:

```python
from anthropic import AnthropicAWS

client = AnthropicAWS(api_key=key, aws_region="us-west-2")
```

Other SDKs spell the options differently:

| Language | Region | API key |
| --- | --- | --- |
| TypeScript, PHP | `awsRegion` | `apiKey` |
| Go | `AWSRegion` | `APIKey` |
| Java | `.region()` | `.apiKey()` |
| C# | `AwsClientOptions.AwsRegion` | `AwsClientOptions.ApiKey` |
| Rust | `.region()` | `Auth::ApiKey` |

The key is only for API key authentication.